**I've been asked for a report of Claude Tag settings across all our Slack channels. What order do I make the API calls in?**

Go from workspaces down to channels, using the Claude Tag API (beta, Claude Enterprise organizations only):

1. Call List Slack Workspaces with `include_inherited` set to `true` (`includeInherited` in Java and PHP, `IncludeInherited` in C# and Go).
2. For every workspace returned, call List Slack Channels with the same flag, identifying the workspace by Slack's own ID from `slack.workspace_id`.
3. If your organization has connected a Slack Enterprise Grid, list the channels stored under the Grid's ID as well.

Read each list through to its last page so the report doesn't miss workspaces or channels. The inherited flag makes the results reflect the settings that apply.